AI-generated code that merely works has not yet met the standard set by the Claude Academy course AI Fluency for Builders. The course has builders examine such output for correctness, quality, fit, experience and responsibility, which it calls the five lenses. For designs and user experiences built by AI, learners practice giving critiques specific enough that they can be acted on. These evaluation skills belong to the 4D Framework competency named Discernment.